**Telling interim captions from final ones in the Zoom Video SDK for Web**

Live transcription in the Zoom Video SDK for Web produces both interim (partial) results and final results, and an app can tell them apart by one field. A final result has `done` set to true, while a partial one has it set to false. The transcribed words are in `text`, accompanied by `displayName` and `userId`. These four fields make up the payload of the `caption-message` event. This listener logs final results only:

```javascript
client.on('caption-message', (payload) => {
  const { text, displayName, done } = payload;
  if (done) {
    console.log(`${displayName}: ${text}`);
  }
});
```